Each morning a bakery-wholesale app gathers overnight order notes and hands them to an agent. The code opens a run, then loops through the notes, sending them one at a time. The developer would prefer to hand everything over at once.

The optional `initial_events` array on CreateSession in Claude Managed Agents (beta) does this. The create call delivers the events and starts the agent loop too. The array holds up to 50 events, and only two types are allowed: `user.message` and `user.define_outcome`.

```json
{
  "agent": "agent_abc123",
  "environment_id": "env_abc123",
  "initial_events": [
    { "type": "user.message", "content": [{ "type": "text", "text": "Cafe Lumen: 40 baguettes." }] },
    { "type": "user.message", "content": [{ "type": "text", "text": "Draft today's bake list." }] }
  ]
}
```

Validation is all-or-nothing: one invalid entry fails the whole set, so the app should check every note and the count before sending.